**A user's own Auto mode rules in Claude Desktop on 3P**

Users who want personal rules for the Auto mode safety classifier can keep `autoMode` entries in `~/.claude/settings.json`. Local Code sessions pick these up alongside the device's Claude Code managed settings, which they read unless server-managed settings or a Claude apps gateway's `code` settings take priority. Tasks behave differently: they use the device's managed settings but skip `autoMode` entries in both the user's file and server-managed settings. For help drafting the personal entries, the user runs `/auto-mode-setup` in a local Code session.